**Porting our S3 alert job to Google Cloud Storage**

*Our poller lists `review-cases/` on S3. What changes for an Enterprise Frontier Safeguards bucket on GCS?*

The paths gain a leading folder. In a Google Cloud Storage Case bucket set up with the Terraform file from the Claude Console, every path begins with a folder named after your Anthropic organization ID. For Enterprise Frontier Safeguards (beta on Claude Platform), point the job at these two locations:

```
<organization ID>/review-cases/
<organization ID>/review-notices/
```

The first holds Safety Case files and the second holds Safety Notice files. List both on a schedule with the Cloud Storage JSON API's `Objects: list` method, and raise an alert for each new object.